**On Windows, Claude Desktop just skips registry policy keys it doesn't know, doesn't it? Some older installs lost their connection after I created a policy with one new key.**

It skips them only when the policy holds something else it knows. A machine policy (`HKLM`) made up entirely of keys that the installed Claude Desktop version doesn't recognize turns off the settings from the in-app configuration window, the Enterprise Admin Console, or a bootstrap server. The connection is among those settings, which matches what you saw.

If the same policy also holds a key that the version recognizes, Claude Desktop ignores the unrecognized key. Update each device before adding a key that its version doesn't recognize.